**What has Palo Alto Networks built on Claude Opus? Is it software I install, or something else?**

Palo Alto Networks' offering is an expert-led service called Unit 42 Frontier AI Defense. According to Anthropic's May 21, 2026 article, it uses Claude Opus to find hidden vulnerabilities, map how they chain into critical attack paths, and build a roadmap for hardening against AI-enabled attacks. The service pairs that exposure analysis with a benchmarked blueprint for machine-speed defense and with hands-on transformation work. Sam Rubin, SVP of Unit 42 at Palo Alto Networks, explained the motive: "As attackers weaponize frontier models to automate cyberattacks, the defense must move faster."